# Glossary: the streaming types of the Anthropic Java SDK

Java code that streams a reply from the Claude API through `messages().createStreaming(params)` works with the types defined here.

**`StreamResponse`** (`com.anthropic.core.http`). A synchronous client returns this type from `createStreaming(params)`.

**`AsyncStreamResponse`** (`com.anthropic.core.http`). An asynchronous client returns this type from the same method. It is what `client.async().messages().createStreaming(params)` yields.

**`RawMessageStreamEvent`** (`com.anthropic.models.messages`). This class represents one chunk of a message stream, and synchronous and asynchronous streams both deliver it.

**`AsyncStreamResponse.Handler`**. An object of this type is handed to `subscribe()`. Its `onNext(RawMessageStreamEvent chunk)` method is called with every event. Its `onComplete(Optional<Throwable> error)` method reports the end of the stream. When the `Optional` holds a failure, `error.get()` returns it, and `throw new RuntimeException(error.get())` rethrows it.

**Streaming `Executor`**. This is the `java.util.concurrent.Executor` on which async streaming runs. With no configuration, every client has a dedicated cached thread pool for the job, which keeps the current thread from blocking.

**`MessageAccumulator`** (`com.anthropic.helpers`). This helper records events while they are processed. `MessageAccumulator.create()` makes one, `accumulate` takes each event, and `message()`, read after the stream, returns a `Message` similar to what the non-streaming API would have returned.

**`BetaMessageAccumulator`**. This counterpart produces a `BetaMessage` object and is used in the same manner.

The following snippet shows a handler in use. `IO.println` is JDK 25 style, and `System.out.println` replaces it on earlier versions.

```java
client.async().messages().createStreaming(params).subscribe(new AsyncStreamResponse.Handler<>() {
    @Override
    public void onNext(RawMessageStreamEvent chunk) {
        IO.println(chunk);
    }

    @Override
    public void onComplete(Optional<Throwable> error) {
        if (error.isPresent()) {
            throw new RuntimeException(error.get());
        }
    }
});
```